Every morning, a surf-shop app's agent should read forecasts from two tide and swell websites that the owner has already picked. The developer enabled page reading, yet nothing comes back in the locked-down sandbox.

In Claude Managed Agents, known sites may need listing in two places. First, they belong in `allowed_domains` on the enabled web tool, whether that is `web_fetch` (reads a URL) or `web_search` (finds pages). Second, when the environment uses `limited` networking, the same sites also go in the environment's `allowed_hosts`. With no hosts listed there, the web tools return no page or search result, which explains the empty mornings.

One side effect deserves attention: a host added to `allowed_hosts` is opened to the sandbox as well, not just to the web tool. The developer therefore adds the two forecast sites and nothing beyond what the job needs.